The filter-gadgets skill, part of the Gadget Flow plugin for Claude, narrows Gadget Flow products by a shopper's criteria. Those criteria can be budget, price range, category, brand, collection, use case, must-have features, availability or current discount. The plugin's listing says to use the skill when, for example, a shopper adds a budget or says "under" a price.